`client.beta.organization.api_keys` is the Python SDK accessor for an Anthropic organization's API keys in the Claude Admin API. It maps to `/v1/organizations/api_keys` and provides `list` and `update`.

```python
keys = client.beta.organization.api_keys.list()
```

The `ant` CLI spells the resource with a hyphen instead of an underscore, so the commands are `ant beta:organization:api-keys list` and `ant beta:organization:api-keys update`.